# Questions and answers: credentials in Claude Tag

These answers cover Claude Tag (Claude in Slack) channel sessions in an Anthropic-hosted environment. Agent Proxy is the network layer between a session's sandbox and any external host.

**Where does a credential live after I add it?**
It's kept in a separate credential store, not in Agent Proxy itself.

**How does it get onto a request, then?**
When an outbound request matches a rule, Agent Proxy retrieves the credential from the store and injects it at request time. The injection happens at the boundary, outside the sandbox.

**Can I open the settings later and read the value back?**
No. A saved credential is not displayed again, because the setup screens are write-only.

**Could the credential be sent to a host I didn't intend?**
In an Anthropic-hosted environment it travels only to the hosts you named when adding it. Sessions behind a self-hosted Agent Proxy are a separate case, and this answer doesn't extend to them.

**Naming a host is too broad for my API. Can I go tighter?**
Yes. A credential can be narrowed to one host, one path prefix, or read-only methods.

**What happens when Claude calls a host nobody approved?**
Agent Proxy blocks the request. An outbound request gets through only when a credential's allowed websites, an allowed domain, or the environment's network access level permits it.

**Does GitHub traffic follow those rules?**
GitHub API requests and git operations don't pass through Agent Proxy. They use the separate GitHub proxy.